Safe use of async tools is something to study ahead of building on this Claude Managed Agents feature, which is in beta on select models and lets an agent continue while its tool calls run. The topic carries the most weight when one of the agent's tools takes a risky step, with a deploy and a payment as examples. It also concerns any application that relies on approvals.